# Configuration review: connector settings in Claude for Government

An administrator submitted a connector plan for Claude Desktop on Claude for Government. Each proposal is followed by the review comment.

**Proposal: switch a tool on under Tool policy so members are asked only once.**
This won't behave as expected. **Tool policy** is where an administrator switches individual tools of an administrator-added connector on or off. A tool that is on requires approval each time Claude uses it, and no lasting approval is offered. A tool that is off is blocked. In both states the user's own controls are locked.

**Proposal: leave rarely used tools out of the policy to keep them unavailable.**
Leaving a tool unlisted doesn't block it. An unlisted tool has no organization rule, so the user's own choices decide whether Claude asks first. Tools that the server adds later are in the same position. The connector's widgets can also use unlisted tools without asking the user, and a tool carrying the **Widget tool** badge counts as unlisted while it is on. Switch off anything that should be blocked.

**Proposal: disable Auto mode whenever this connector is attached.**
Auto mode, shown in Cowork as **Automatically approve**, can't be disabled for a single connector. Switch the relevant tools off under **Tool policy** on the Config page.

**Proposal: switch off each Microsoft 365 write tool individually.**
The **Microsoft 365** card has no per-tool setting apart from **Optional tools**. The connector is read-only until an administrator selects write permissions under **Access** on that card, so leaving those permissions unselected achieves the aim.